**I already sent my teammates the link to a Cowork live artifact. If I republish it so I can edit it, do I have to send everyone a new link?**

No, the link they have is enough. A live artifact, meaning one made in Claude Cowork before August 19, 2026, has to be republished as a new artifact before you can edit it, which you do by opening it and clicking "Share." When the live artifact was already shared, the dialog shows its existing link. People who hold that link see the new version, so there's nothing to resend. Keep in mind that your teammates will be looking at the republished version when they use that link.